Role assumptions by Anthropic show up plainly in the logs of a hotel group's AWS account, yet the engineer behind its housekeeping-schedule assistant can't find a single file being written to or removed from the bucket. She wonders whether anything is being stored at all.

The gap comes from how AWS CloudTrail works. For customer-owned storage on Amazon S3, which belongs to Claude Platform's Enterprise Frontier Safeguards beta, CloudTrail **Event history** lists the calls in which Anthropic assumes her IAM roles. Object reads, writes, and deletes are a different category, called Amazon S3 data events, and Event history leaves them out. If she wants CloudTrail to record that object-level activity, she has to turn on data event logging for the bucket. AWS charges for data event logging, unlike the no-setup 90-day view of role assumptions.